When someone without a working GitHub connection on claude.ai creates a session in a Claude Code self-hosted environment whose runner uses Anthropic-managed git, the clone fails. The operator should ask that person to open their claude.ai settings and connect GitHub, or reconnect it. The failure is identifiable by a git error containing `GitHub authentication required. Please reconnect your GitHub account.` The feature is part of self-hosted environments, in public beta for Team and Enterprise plans.